Key Metrics is a core question in the data-context-extractor skill from Anthropic's Data Analyst plugin (anthropics/knowledge-work-plugins). Claude is directed to ask, "What are the 2-3 metrics people ask about most? How is each one calculated?" It listens for three things: exact formulas, with ARR = monthly_revenue × 12 as the skill's example; the tables and columns that feed each metric; and time period conventions such as trailing 7 days or calendar month.